**When the countdown starts for a long-running chat**

A grant writer at a university foundation began a Claude conversation in January and still adds to it every week. She hears that her organization, which is on the Claude Enterprise plan, removes chats after 60 days, and she worries that the January start date puts her thread at risk.

The removal comes from custom data retention controls, an Enterprise plan feature in which a Primary Owner or Owner sets how long Claude stores chats and projects. Retention is based on the last observed activity. For a chat, the period starts from the time of the last message in the conversation, so the date that the conversation began is not the starting point. Her most recent message is what the 60 days are counted from.

One exception matters: custom retention periods set for projects supersede those set for chats.